Claude calls the quickstart's sample MCP server at `https://echo.<your-tunnel-domain>/mcp`, although nothing on the machine listens on a public port. In MCP tunnels on Claude Platform (research preview), the proxy connects that address to a container by its first label. The label `echo` matches an entry in the `routes` map of `config/mcp-proxy.yaml`, and the entry names port 9000 on the `hello-mcp` container. Written out in full, that entry is `echo: http://hello-mcp:9000`.